**Bypassing permissions again after resuming a Claude Code session**

You ran a Claude Code session with permissions bypassed, exited, and resumed it from the terminal without `-p`. The session now sits in whatever permission mode a fresh session would get. This is expected, because a stored `bypassPermissions` mode is one of the exceptions to terminal resume restoring the earlier mode.

Turning it back on happens at launch, in one of two ways. You can pass one of the mode's launch flags, or you can set `permissions.defaultMode: "bypassPermissions"` in user settings, in settings passed with `--settings`, or in managed settings.